**Q: Updating an agent in the Claude Platform's beta Bedrock API is a POST to the agent's own URL, right? Same path I'd use to fetch it?**

Yes. In the beta Bedrock API, fetching and updating one agent share the path `/anthropic/v1/agents/{agent_id}`, and the HTTP method decides which happens: `GET` returns the agent and `POST` updates it. Creating and listing work the same way one level up, on the collection path without an ID.

```
POST /anthropic/v1/agents               Create Agent
GET  /anthropic/v1/agents               List Agents
GET  /anthropic/v1/agents/{agent_id}    Get Agent
POST /anthropic/v1/agents/{agent_id}    Update Agent
```

A `POST` without `{agent_id}` therefore makes a new agent, and a `POST` with it changes an existing one.